**Does the "Cowork for Nonprofits" webinar help with deciding whether a task belongs in Cowork or in a regular Claude chat?**

Yes, that choice is one of the listed topics. Anthropic's one-hour, on-demand webinar "Cowork for Nonprofits" covers when to hand a job to Cowork instead of chatting with Claude. It pairs that question with a second one: which kinds of nonprofit work Cowork is suited for. The distinction follows from how Anthropic describes Cowork, as Claude you can hand off work to. A person says what they need, points Cowork at the source material, and receives a finished output. Nonprofit staff unsure which of their jobs fit that pattern will find both questions among the session's stated learning points.